# Lab exercise: two OAuth-protected servers in one request

In this exercise you attach two remote Model Context Protocol (MCP) servers to a single Messages API call through the MCP connector (beta). Both servers require OAuth, so you obtain a test access token for each. Node.js must be installed.

**Part 1: get a token.** Start the MCP inspector:

```bash
npx @modelcontextprotocol/inspector
```

1. In the left sidebar, set **Transport type** to **SSE** or **Streamable HTTP**.
2. Enter the first server's URL.
3. Click **Open Auth Settings** in the right area, then **Quick OAuth Flow**, and authorize on the OAuth screen.
4. In **OAuth Flow Progress**, click **Continue** until **Authentication complete** appears.
5. Copy the `access_token` value, then repeat these steps for the second server.

**Part 2: build the request.** Every server needs its own definition in `mcp_servers` and its own `mcp_toolset` entry in `tools`. The toolset's `mcp_server_name` matches the definition's `name`. Paste each token into the `authorization_token` field of the server that it belongs to.

```json
{
  "mcp_servers": [
    {"type": "url", "url": "https://mcp.example1.com/sse", "name": "mcp-server-1", "authorization_token": "TOKEN1"},
    {"type": "url", "url": "https://mcp.example2.com/sse", "name": "mcp-server-2", "authorization_token": "TOKEN2"}
  ],
  "tools": [
    {"type": "mcp_toolset", "mcp_server_name": "mcp-server-1"},
    {"type": "mcp_toolset", "mcp_server_name": "mcp-server-2"}
  ]
}
```

Add `model` (for example `claude-opus-5-6`), `max_tokens` and `messages`, and send one MCP beta header that your platform accepts. Each toolset can also take settings of its own through `default_config`.

**Check question.** Who keeps the tokens valid? The developer does. The connector accepts a token that already exists, so the OAuth flow has to finish before the API call, and the application refreshes the token as needed. The inspector procedure is meant for testing.